**Can I reuse my tuned effort level from the previous model?**

*We did a careful effort sweep on an earlier Claude model. For the switch to Claude Fable 5.2, I'd like to keep that value and skip straight to prompt edits. OK?*

Redo the sweep first. Effort levels rank the same way across Claude models, but the amount of thinking at a given level can differ. A migration to Claude Fable 5.2 begins by setting `effort` to `high` explicitly, even though `high` is already this model's default on the Claude API. Next, run your evals at `medium` and at `xhigh` too. On Claude Fable 5.2, effort governs how much the model thinks, how many tool calls it makes, turn duration and token use. Reviewing your carried-over prompts is the step after this one.